Finding out which install handled a test call on a Claude Enterprise MCP tunnel takes a look at each cluster or host. Keep repeating the call until every one logs a new line, except when the procedure names a specific install. Look no later than 2 minutes after the call, in that install's own directory, name and cluster context. The place to look is the `mcp-proxy` log.

```bash
# Docker Compose
docker compose logs --since 2m mcp-proxy | grep "request completed"

# Helm
kubectl -n mcp-tunnel logs -l app.kubernetes.io/component=gateway \
  -c mcp-proxy --prefix --tail=-1 --since=2m | grep "request completed"
```